**Project scope for Claude Code plugins**

Project scope enables a Claude Code plugin for everyone who works in a repository. It does so through the `.claude/settings.json` file committed to that repository. Enabling is separate from installing, however: each collaborator still has to install the plugin on their own machine. A plugin is a bundle of components, such as skills, agents, hooks, and MCP servers, that Claude Code loads as one unit.